**Support reply: "We use Claude on Google Cloud. Can we send `inference_geo`?"**

Thanks for writing in. The answer depends on which of the two Google Cloud offerings your project uses, because they treat inference location differently.

On *Claude Models on Google Cloud (Google managed)*, the parameter is not applicable. The endpoint URL or inference profile determines the region there, just as it does on Amazon Bedrock.

On *Claude Models on Google Cloud (Anthropic managed)*, `inference_geo` is available, as it is on the first-party Claude API and on Claude Platform on AWS. It controls where model inference runs for one request, it needs a Claude 4.6 or later model, and it takes one of two values:

- `"global"` is the default. It lets inference run in any available geography, for optimal performance and availability.
- `"us"` confines inference to US-based infrastructure.

You also asked whether US-only inference can be switched on once for a whole workspace. On the Anthropic managed offering it cannot. Every workspace there allows all inference geos and has `"global"` as its default inference geo, and the Claude Console displays both settings as read-only. To get US-only inference, put `inference_geo: "us"` on each request; a request that leaves it out falls back to `"global"`. Workspace geo, the separate setting for data at rest and endpoint processing, is not configurable on that platform either.

Two more limits matter if your team also calls Claude elsewhere. The parameter does not apply on Claude in Microsoft Foundry, and the OpenAI SDK compatibility endpoint does not offer it.